**My eval flow never searches the web, so that column in the hillclimb report is just clutter. I'm on the built-in adapter. Which file do I touch?**

Write `.claude/hillclimb/<flow>/_state.json`, replacing `<flow>` with your flow's name. The built-in adapter, which reads your run directory and produces `state.json` for the renderer, passes `perf_fields` and `metrics` through from that file when present. That overrides the columns with no custom adapter involved.

```json
{
  "perf_fields": [
    { "id": "cost_usd" },
    { "id": "in_tokens" },
    { "id": "out_tokens" },
    { "id": "latency_s" }
  ]
}
```

This list leaves out `web_searches` and `tool_calls`, both part of the default set. Add a `metrics` array to the same file to override the graded metrics too.